Clear Street MCP has four uses in its Claude marketplace listing. The listing says it can be used to research opportunities, to analyze portfolio performance, to assess risk scenarios, and to evaluate sophisticated trading opportunities and hedging strategies. These are the listing's own descriptions of what the Clear Street plugin is for.